**Doesn't `linked_organization_spend_limit_reached` always mean that the customer used up the cap for our app? They insist they never set one.**

No, the app's cap is only one of three causes. In Linked billing (Claude Platform OAuth, beta), where your requests are billed to a customer's Claude organization, this error can come from the customer's cap for your app, from the organization's **Monthly spend limit**, which covers all of its usage, or from a lack of credit that can pay. The error doesn't say which one applied, and your app can't see the cap. Ask the customer to check all three: the cap, the limit and their credit. If your app has no cap of its own, the customer's default cap applies to it, if they set one.